**Q: So if I've got this right, Claude for Manufacturing is supposed to warn us how a new connector will break and also put a name on who repairs it?**

That's correct on both counts. The plugin's custom-connector skill groups connectors into numbered tiers and lists how the tiers fail. Before handing a connector over, Claude is told to state the specific failure mode for the tier that was built, and to name who fixes it. The skill explains why the owner matters: a failure mode with no owner gets no response until a downstream skill reports something wrong and someone traces the problem back to the connector.